Three agents and six other components appear in the listing of one legal plugin in the Claude marketplace. The agents follow up on signed deals (deal-debrief), propose playbook updates (playbook-monitor) and post upcoming renewals (renewal-watcher). The other six trace amendments (amendment-history), learn the team's practice (cold-start-interview), adjust the practice profile (customize), route issues to approvers (escalation-flagger), manage matters (matter-workspace) and triage NDAs (nda-review). All nine belong to Commercial Legal.